**Remote connectors and desktop extensions in Claude**

Remote connectors and desktop extensions are the two ways that Claude connects to a user's tools. A remote connector makes the connection through the web. A desktop extension makes it through the Claude Desktop app and runs locally. Remote connectors work on every Claude surface, including web, mobile, Cowork, Claude Desktop and Claude Code, whereas desktop extensions are limited to Claude Desktop and Claude Code.